Default encryption on an Amazon S3 bucket used for customer-owned storage is checked again when a workspace is attached. In Enterprise Frontier Safeguards (beta), a bucket is registered, activated, and then attached to a workspace through the Admin API. If the bucket's default encryption key changed after activation and no workspace uses the bucket yet, Anthropic refuses the attach request. Passing the checks at activation does not carry over, because Anthropic examines the bucket once more at the attach step.